Level 2 of the Claude Cookbook retrieval augmented generation (RAG) guide, published July 2, 2024, uses chunk summaries in two phases: when embeddings are created and when retrieved documents are passed to the large language model (LLM). The aim is a more comprehensive and focused context. For every relevant chunk, the summary serves as a concise overview and the full text supplies the detailed information. The guide presents more accurate and relevant answers as a potential result, not a guaranteed one.